An IT administrator wants every engineer to have the company's code review plugin in Claude Code, and wants an outdated plugin gone for good. Wiki reminders haven't worked, because people edit their own settings files.

Managed settings, the policy layer that administrators control, solve both problems. An `enabledPlugins` entry there reaches every user the policy covers and outranks all other sources. A value of `true` force-enables the plugin, while `false` blocks it:

```json
{
  "enabledPlugins": {
    "<id-to-force-on>": true,
    "<id-to-block>": false
  }
}
```

Neither value can be overridden by a user's `~/.claude/settings.json`, a project's `.claude/settings.json`, `.claude/settings.local.json`, a `--settings` value or an `--add-dir` directory. The settings sources merge per plugin id, so plugins the administrator leaves unlisted stay under the control of those lower sources.